An operations coordinator at a shipping firm checks an old supplier website and a dashboard his company built for itself. Claude has no connector for either one, meaning no ready-made link between Claude and the tool, and he wonders how Claude could help with them at all.

According to Anthropic, this is what Background mode for computer use is for: tasks that don't have a connector, such as an internal dashboard or a legacy portal. In this mode Claude works on the Mac directly by clicking, typing, and opening apps while the coordinator keeps working in another window. Background mode was announced on September 2, 2026, and is in beta on Pro and Max plans in the Claude Desktop app on macOS.